**A shared config says 45**

A construction-bid estimator is being deployed to a new cloud with an old configuration file, which limits each request to 45 minutes of work. The number passed validation, so the engineer assumes it is fine.

That limit is `server_timeout_minutes`, sent with the beta header for Resumable Messages, the feature that continues a paused turn with a resumption token. In general the field takes any integer from 15 to 60, so 45 is legal. It is the wrong choice on Claude Models on Google Cloud (Anthropic managed), because a request there can end after 30 minutes and leave no token, before a 45-minute timeout would pause it.

For this deployment the ceiling is 29 and the floor is 15. An override such as this one stays inside the range:

```json
"server_timeout_minutes": 29
```